**`type` and `name`: declaring the bash tool in Python**

`type` and `name` are the two required fields of a Claude API bash tool definition. The `type` carries the tool version, currently `bash_20250124`, and the `name` must be `bash`. In the Anthropic Python SDK, the definition goes in the `tools` list:

```python
client = anthropic.Anthropic()

response = client.messages.create(
    model="claude-opus-5-6",
    max_tokens=1024,
    tools=[{"type": "bash_20250124", "name": "bash"}],
    messages=[
        {"role": "user", "content": "Show how much disk space this folder uses."}
    ],
)
```